**What's the point of giving a Claude agent in Notion a skill if it can already build a presentation?**

Notion product manager Eric Liu's view is that skills are more about how an agent does something and not so much about whether it can do it. He used PowerPoint as the example when talking to Anthropic about Notion's agents built on Claude Managed Agents. Knowing how to make a PowerPoint isn't the issue, he said. What a skill conveys is closer to: "Hey, this is our flavor of PowerPoint. This is how we like it written." On that view, a skill records a team's preferences for the output.